# Glossary: the vocabulary of Anthropic's Safety Cases API

**Safety Cases API.** A beta part of the Compliance API for finding, reading and responding to Safety Cases over HTTP. It is in beta on the Claude API, Claude Platform on AWS, and Claude Models on Google Cloud (Anthropic managed).

**Safety Case.** A record from Anthropic that lists flagged messages for an organization to investigate and answer. Its object type is `compliance_review_case`, with an ID such as `rvc_01Hq3Zt8KpWv5NcR2yLbXs7D`. `GET /v1/compliance/review/cases/{case_id}` reads one.

**Safety Notice.** A message from Anthropic, of type `compliance_review_notice`, with an ID such as `rvn_01Jt5Yw2MnQx8VbK4zRcHd6F`. It concerns either particular Safety Cases, named in `case_ids`, or the whole organization.

**Kind.** The category of a Safety Notice, in `kind.type`. The documented values are `response_requested`, `warning` and `question`. More may be added, so a client should tolerate unfamiliar ones.

**List response.** The wrapper around either object type: results in `data`, plus `next_page`.

**Close reason.** The value in `status.reason.type` once `status.type` is `closed`:

- `responded`: Anthropic has the organization's response.
- `window_ended`: 7 calendar days passed from `created_at` with no valid response reaching Anthropic.
- `ended_by_anthropic`: Anthropic ended the Safety Case ahead of that point.

Anthropic can introduce further reasons.

**Safety Case file.** A Safety Case that Anthropic writes to a bucket in the customer's own cloud account, giving a second way to read and respond. Compared with the API object, it lacks `type` and `organization_id` and gains `schema_version`, `transcripts[].object_key` and `derived_data_object_keys`.

**Safety Notice file.** The file counterpart of a Safety Notice. It carries the same fields as the API object, minus `type` and `organization_id`, plus `schema_version`.